**Status of Claude Opus 4.5 and Sonnet 4.5**

*We have services on Claude Opus 4.5 and Claude Sonnet 4.5, and both end requests with a partial assistant message. What's their status, and will migrating be just an ID change?*

On Anthropic-operated platforms, Claude Opus 4.5 is deprecated, and Claude Sonnet 4.5 is retired. All requests to a retired model fail. Partner-operated platforms decide their own retirement schedules, so check the one that you use. Anthropic's Model deprecations page lists retirement dates and recommended replacements.

Changing the ID won't be enough for your services. An `assistant` message placed last in `messages` is a prefill, and the recommended replacements for both Claude Opus 4.5 and Claude Sonnet 4.5 don't accept one. Remove the prefill when you migrate and end `messages` with a `user` message.